Four sets of agent instructions sit in a fitness-tracking app's GitHub repository, and the agent was told about none of them. The developer had filed them wherever seemed tidy.

Claude Managed Agents discovers repository skills (instructions in a `SKILL.md` file, loaded when a cloud-sandbox session mounts a `github_repository` resource) only at `.claude/skills/<skill-name>/`, one directory level deep at the repository root. These locations are not discoverable:

- A bare `.claude/skills/SKILL.md` with no skill directory.
- Anything nested deeper, such as `.claude/skills/tools/code-review/SKILL.md`.
- A `skills/` directory outside `.claude`.
- A `.claude/skills` inside a package subdirectory, although those skills can still surface when the agent reads files under that subtree.

The fix is to give each skill its own folder directly under the root `.claude/skills`, such as `.claude/skills/code-review/SKILL.md`. The scan happens once at session start, so the moved files need a new session.